Late on the last day of close, an accounting manager at a software firm finds that an account's opening balance plus the month's movements misses the ledger's closing balance by a small amount. A teammate suggests adding an "other" line to make it agree.

The roll-forward skill in Anthropic's anthropics/financial-services repository rules that out. It requires the schedule to foot, meaning the lines must add up to the ending balance:

`X + A + B − C − D + E + F = Y`

Here X is the beginning balance, A additions, B accruals booked, C reversals, D payments, E reclasses or adjustments, F FX (foreign exchange) translation and Y the ending balance. If the equation fails, the gap is an unexplained item, and the instruction to Claude is "surface it, don't plug it." The manager sees the difference reported rather than hidden in a balancing entry.